Fixing one misspelled venue name in a listing file ought to be quick, yet an event-ticketing company's agent takes a detour: it writes instructions for a helper, starts the helper, waits for its report, and only then confirms the edit.

The company uses a multiagent session in Claude Managed Agents (beta), where a coordinator agent hands tasks to subagents. A small single-step task is a poor fit for that arrangement. Each delegation costs a round-trip and a re-briefing, because the subagent sees none of the coordinator's conversation and has to be told the paths, constraints and report format.

The coordinator should do such edits directly, and its `system` prompt is the place to say what is too small to delegate: "Make single-field corrections yourself. Hand off only work that spans many listing files." Delegation stays useful for parallel research, heavy reading and narrow specialists.